"MCP servers" labels a field with two jobs in the Claude Console's builder for Claude Managed Agents (beta). The first job is adding servers: the field takes remote MCP servers, and each one is entered by its URL. The second is authentication: this is where the developer authenticates the agent so that it can take action on the developer's behalf.